**When the WSL policy status check runs**

Claude Desktop's policy status check for WSL (Windows Subsystem for Linux) is tied to the startup of Claude Code. Each time Claude Code starts in WSL for a Code session, Claude Desktop asks it whether it applies the organization's policy values. This timing holds in Claude Desktop 18.19841.0 or later. A further check after each turn needs Claude Desktop 19.56994.0 or later and happens only after Claude Code has answered no.